**How to Use SCIM Groups with Custom Roles in Claude Enterprise**

On the Enterprise plan, custom roles are assigned to groups, and groups can come from two places. Manual groups are created in Claude, and their membership is managed in Claude's organization settings. SCIM groups are synced from an identity provider (IdP) such as Okta or Entra ID, and their membership is managed in that IdP. An organization can use both types together, and either type can be assigned to a custom role.

To grant a feature through a SCIM group:

1. Confirm that the member's role is "Custom." Custom role permissions apply only to those members, so the IdP group should be mapped to "Custom" in the role mappings table under Organization settings > Organization and access.
2. Assign the SCIM group to the custom role that grants the feature, just as with a manual group.
3. Add the person to the group in the IdP. They pick up the role on the next sync.
4. If the change shouldn't wait for the next scheduled sync, open the Groups section of Organization settings and click "SCIM sync" to force one immediately.

To revoke access, remove the person from the IdP group. The permission is removed on the next sync.

**With parent and child organizations:** groups and SCIM sync are managed at the parent and shared across all of its children. A membership change or a resync therefore propagates to every child organization under that parent. Role assignments and spend limit assignments behave differently: each child configures its own, and a change in one child leaves the others alone. Step 2 is consequently done separately in each child organization where the group needs a role.